Reviewing a colleague's new setting for anthropic-sdk-typescript, Amara asks what happens when a user enables it for the whole client and wants it disabled for a single call. She also notices that an environment variable silently wins over the value passed in code.

The repository's CLAUDE.md has rules for both points. An on/off option accepts both values, so that a caller can turn a client-level setting off for one request. An option that could only be switched on would give the caller no way to do that. As for precedence, the environment never overrides a value the caller set on purpose, unless the caller asks it to.

A third rule concerns documentation: the doc comment of an option that has a default says what the default is. Amara requests the off value, the corrected precedence, and a doc comment stating the default.